**Why usage metrics leave the terminal during a Claude Code sign-in**

Some usage metrics go out while a developer signs in to an Enterprise Admin Console organization from Claude Code in the terminal. They have two destinations: Datadog (`http-intake.logs.us5.datadoghq.com`) and `api.anthropic.com`. At that moment Claude Code has not yet downloaded the console's telemetry setting, since that download follows the sign-in. An admin should therefore expect this traffic even after turning on **Block nonessential telemetry**.